**Exercise: find the faults in these Claude Tag Bundle repository lists**

The lists below were drafted for a Bundle in the Claude Tag API (beta, Claude Enterprise organizations only). `repositories` grants write access and `read_only_repositories` grants read-only access. Assume that `northwind` is a github.com organization with Claude's GitHub App installed and a connection in claude.ai, that `mlee` is a personal account, and that `git.example.com` is a GitHub Enterprise host set up in claude.ai, where `infra` has that host's GitHub App installed.

```json
{
  "repositories": [
    "github.com/northwind/web",
    "mlee/dotfiles",
    "git.example.com/infra/*"
  ],
  "read_only_repositories": [
    "northwind/*",
    "git.example.com/tools/linter"
  ]
}
```

**Answers**

1. `github.com/northwind/web` is wrong. The `host/` prefix names a GitHub Enterprise host and is never `github.com`. Write `northwind/web`.
2. `mlee/dotfiles` is wrong. The `owner` part has to be a GitHub organization, and a personal account doesn't count as connected.
3. `git.example.com/infra/*` is valid in the write access list. It covers whatever the App reaches in `infra` today and whatever it reaches there later. If the installation were suspended, `infra` would no longer count as connected.
4. `northwind/*` is in the wrong list. Wildcards are accepted only for write access, so read-only repositories are named one at a time, as in `northwind/design-system`.
5. `git.example.com/tools/linter` is also misplaced. The read-only list accepts only `owner/repo` on github.com, which leaves the write access list as the one list that takes a GitHub Enterprise entry.

For any entry that names a single repository, also confirm that the App's installation covers it, because the installation determines which repositories the App reaches.